Imagine that several requests to a Claude Platform workspace fail overnight because its encryption key was disabled, and an administrator re-enables the key in the morning. The overnight requests are not run again by that step. The same holds if the key was revoked and Anthropic's access is later restored. This is how recovery works for a customer-managed key (CMEK), the key an organization holds itself and uses through Enterprise Data Controls or the beta Enterprise Frontier Safeguards.